# Troubleshooting: An npm-Based Server Is Not Ready for the MCP Registry

These checks apply to a TypeScript Model Context Protocol (MCP) server distributed on npm and published to the MCP Registry (currently in preview) with GitHub-based authentication.

**Is the package on npm?** The Registry does not store artifacts; it hosts metadata only, so the package has to exist on npm before the server is published to the Registry. Open the package's npm URL to confirm, for example https://www.npmjs.com/package/@my-username/mcp-weather-server. If the package is not there, build and publish it:

```bash
npm install
npm run build
npm adduser   # if necessary
npm publish --access public
```

`npm install` brings in dependencies, `npm run build` produces the distribution files, and `npm adduser` authenticates to npm when that is needed.

**Does `package.json` contain `mcpName`?** The Registry verifies that a server's underlying package matches its metadata, and an npm package needs this property for the check. It belongs in `package.json` before `npm publish` runs:

```diff
 {
   "name": "@my-username/mcp-weather-server",
   "version": "1.0.1",
+  "mcpName": "io.github.my-username/weather",
   "main": "index.js",
```

**Does `mcpName` have the right prefix?** Under GitHub-based authentication, the value must start with `io.github.my-username/`, with the publisher's GitHub username in place of `my-username`. The npm package name, `@my-username/mcp-weather-server`, does not meet that rule and stays in `name`.

**Is the value the name you want?** Whatever `mcpName` holds will be the server's name in the MCP Registry.